Following a rebrand, a language-tutoring company moved its internal tools to a new domain. Warnings about its lesson-planning agents still arrive, but clicking through leads to the retired address.

Those links come from one setting on the self-hosted Claude Managed Agents server: `console.url` (environment variable `CMA_CONSOLE__URL`). It holds the address where people open the console on the server, and the risk detection alerts about high-risk sessions and paused agents link to it. Deleting the old value wouldn't help, because there is no default and the alerts have no link without it.

On Docker Compose and Kubernetes, the developer updates the settings file and restarts the server:

```yaml
console:
  url: https://cma.example.com
```

The address must use `https` and have no path, with plain `http` working only for a loopback address or `localhost`. The edit belongs in the existing `console` section, since the server doesn't start if the file has two.